Claude's `bash` and `text_editor` tools differ from its `code_execution` tool in where they run and in their data retention status. The first two are client-side tools that run in your environment, and they are eligible for zero data retention (Legacy ZDR and the beta EFS ZDR) and for HIPAA readiness. The code execution tool, also used through `/v1/messages`, qualifies for neither arrangement, and its container data is retained for up to 30 days.